# Code review: a script that resumes a Claude Code planning session

The change under review continues a Claude Code session non-interactively. That session was launched with `--mcp-config` and `--allowedTools`, ended in plan mode, and is not a running background session. The author expects the run to stay in plan mode with the same MCP servers and tool access.

```
claude -p --resume <session-id> --fork-session "check the tests too"
```

**Comment 1: the default is a fresh mode.** Both `claude -p --resume` and `claude -p --continue` start in the permission mode a new `claude -p` run would use, regardless of where the session ended. Plan mode is the single exception, it needs Claude Code v2.1.246 or later on this path, and it has conditions that this command doesn't meet.

**Comment 2: two conditions fail.** `--fork-session` must be removed, and `--permission-prompt-tool` must be added so that Claude Code can present the plan for approval. The remaining conditions must also hold:

- `--permission-prompts none` isn't passed.
- Neither `--permission-mode` nor `--dangerously-skip-permissions` is passed.
- `permissions.denyInsteadOfPrompting` isn't on.
- The run isn't started through channels.
- No deny rule removes the `ExitPlanMode` tool.

**Comment 3: launch flags are missing.** A resume doesn't restore `--mcp-config` or `--allowedTools`, so add both to the command. The same goes for `--plugin-dir`, `--add-dir`, `--settings`, `--fallback-model`, `--tools` and `--disallowedTools` if the original launch used them. Launch flags are left off only when reopening a background session while it runs, or when resuming a stopped one by full session ID with `--bg`, and this script does neither.